The Function Health integration, which gives Claude access to a Function member's lab results, operates only with the user's consent. Claude connects to Function only when the user explicitly chooses to enable the integration. Anthropic's Consumer Health Data Privacy Policy describes how Anthropic collects, uses, and protects the user's information, so the user knows what to expect.